**A 9am weekday summary of open Slack threads**

To have a channel's open threads and pending items summarized at 9am every weekday, describe the schedule and the content together in a single Slack message:

```text
@Claude every weekday at 9am, post a summary of open threads in this channel and anything that looks like it's waiting on someone.
```

Posting it sets up a scheduled rollup in Claude Tag, which then repeats in that channel without a new request each morning. Claude must be in the channel for the prompt to work.